**Q: When plugin-dev's agent-development skill has a model generate a Claude Code plugin agent, what does its prompt actually ask for?**

The AI-assisted generation prompt takes your description of the agent and sets five requirements. The model must extract the core intent and responsibilities, design an expert persona for the domain, write a comprehensive system prompt, create an identifier, and write a description with triggering conditions plus a short prose summary of trigger scenarios. The identifier must be lowercase with hyphens and 3-50 characters long. The system prompt has its own required contents:

```
   - Clear behavioral boundaries
   - Specific methodologies
   - Edge case handling
   - Output format
   - A "When to invoke" section listing 2-4 trigger scenarios as prose bullets
```

Trigger scenarios are the situations in which Claude should use the agent.